`name` is not a valid parameter on a `computer_toolset_20260801` entry, the declaration of Claude's computer use toolset. Member tool names such as `screenshot` and `left_click` are fixed by the toolset version, so a Claude API request that sets `name` on the entry returns an `invalid_request_error`. Two further restrictions concern what sits beside the entry in `tools`: the same request can't declare a `computer_20251124` entry, which is an earlier tool version, and it can't declare any other tool named `computer`.